**Q: I'm new to Claude plugins and curious about Revalidata Contracts, but I'd like to know what it would cost me before I feed it a pile of leases. How is it priced?**

Revalidata Contracts, the contract deadline reader listed in the Claude plugin marketplace, is priced per contract. The first 3 contracts are free, and each contract after that costs $0.50. At those rates, a first batch of ten leases would come to $3.50: three at no charge and seven at $0.50 each. A fourth contract is the first one you pay for. The plugin's tool list includes one named `prism_buy_credits`, alongside `prism_get_account` and `prism_unlock_contract`.